"Assessment and next steps" is the final section of the Claude Academy course "Model Context Protocol: Advanced Topics". It includes a quiz titled "Assessment on MCP concepts", where MCP is short for Model Context Protocol. A completion badge is also part of this section, listed after the quiz at the end of the course outline.